**MCP tool description and server instruction limits**

MCP (Model Context Protocol) tool descriptions have two separate length limits in the TypeScript Claude Agent SDK, and both started at 2,048 characters. Version 0.3.295 changed the cut for descriptions that the model loads through tool search to 16,384 characters. Version 0.3.296 changed the default limit for descriptions sent up front, and for MCP server instructions, to 4,096 characters. In-process SDK servers were included in each change.